Run 1 of a sample daily Security posture check in the Compliance API, a first run for the organization, ends three ways. `directory_sync_enabled` has a stored `attested`, `accepted_risk` activity and returns `failed_check_accepted_risk`, `in_force`, with the same time: row 1, Match. `allowed_invite_domains` has nothing stored and returns `descriptive` with `attestation` `null`, so rule S4 sets it aside. `oauth_conditional_access` has nothing stored but shows an `attestation` in `state` `review_due`: row 10, Look into, with a placeholder (stand-in record) stored at once and no review.